**Two ways a Docker Compose host qualifies to move on in an MCP tunnel CA change**

Either condition is enough, but no host may be skipped. After you copy certificate files from a new certificate authority (CA) to a Claude Enterprise MCP tunnel host that uses a server certificate you supplied, the host qualifies if its containers were created again following that copy. It also qualifies if the proxy logged a reload, and an entry from before the copy doesn't count. The log line reads `TLS certificate reloaded`, and this command, run in the deployment directory, shows it:

```bash
docker compose logs --since 1h mcp-proxy
```